Five gearbox layouts are under consideration, but the analyst ran out of time and finished results for only three. A junior engineer asks whether the other two could be estimated from their neighbors so the table looks complete.

Under the trade-study-report skill in Anthropic's Claude for Manufacturing plugin, the answer is no. When analysis results exist for only some options, the skill tells Claude to score what is analyzed, report the gap for each unanalyzed option, and never impute a score to fill it in. To impute means to supply a made-up value where no real one exists. The skill cites every score to its source, and a filled-in guess would have none. The engineer gets scores for the three analyzed layouts, plus a separate gap noted for each of the remaining two.